**Cache hits come and go at random once tools enter the conversation**

*We rewrote our Claude agent backend in Go. The history we resend is logically the same each time, so why the coin-flip behavior?*

Look at how the service serializes `tool_use` content blocks, the parts of the history that record Claude's tool calls. Some languages, Go and Swift among them, randomize key order during JSON conversion. Claude prompt caching needs a 100 percent identical prefix, and these two objects don't qualify even though they carry the same data:

```json
{"city": "Paris", "unit": "celsius"}
{"unit": "celsius", "city": "Paris"}
```

Capture the outgoing body for two consecutive calls and compare the keys within each `tool_use` block. If their order shifts, make your serializer emit them in a stable order every time you resend the history.